`example_search_users` and `example_get_user` are the two sample tools in the complete example of the mcp-builder skill's Node/TypeScript MCP Server Implementation Guide (SDK v2). The example is a single file that serves both transports, stdio and Streamable HTTP. `example_search_users` demonstrates pagination, the character limit on responses, and the two output formats, Markdown and JSON. `example_get_user` demonstrates an `outputSchema`, the declared shape of a tool's structured output.